**Setting a spend cap and confirming it in Python**

One dollar and twenty-five cents is written as the string `"125"` when limiting a Claude Managed Agents session (beta), since the value is in cents. A Python program places that string in a small dictionary, hands it over while creating the session, and can then read the stored value back from the session object:

```python
cap = {"type": "limit", "max_list_cost": {"amount": "125", "currency": "USD"}}

session = client.beta.sessions.create(
    agent=agent.id,
    environment_id=environment.id,
    budget=cap,
)
print(session.budget.max_list_cost.amount)  # 125
```

The argument that carries the dictionary is `budget`.